**Q: I keep seeing something called Perplexity Computer among the Claude plugins. What's it for?**

Perplexity Computer is listed as a plugin in the Claude marketplace, and its purpose is to hand off dashboards made in Claude to Perplexity Computer so that you can keep building on them. The listing sums it up in one line: "Hand off Claude dashboards to Perplexity Computer and keep building on them". In practice, you send a dashboard out of Claude, and Perplexity Computer rebuilds it in a new thread that you can continue working on in Perplexity. The listing page has an "Add to Claude" link for the plugin.